Speed from idea to prototype to production was the gain that mattered most to one World Wide Technology executive after the company adopted Claude. Previously, business teams with an idea for a tool had to wait in IT's queue, where requests arrived faster than IT could build them. Greg Schloemann, VP in WWT's AI Transformation Office, said that covering this path much faster than the company otherwise would has been its biggest win, as reported in Anthropic's case study.